The Autonomous Coding Agent is a Claude Quickstarts project (GitHub repository anthropics/claude-quickstarts) powered by the Claude Agent SDK. It demonstrates a two-agent pattern, made of an initializer and a coding agent, that can build complete applications over multiple sessions. Progress is persisted via git and via a feature list, which the agent works through incrementally.